**Our data scientist reads every Claude transcript in a notebook she likes. Should I still give her the eval inputs as a markdown file, since that's the default?**

Put them in her notebook. When you present an eval's input cases for approval, prefer whatever the reviewer already uses to look at prompts and transcripts, whether that is an existing viewer, a notebook or a team markdown convention. The goal is that she actually reads the cases, so match her workflow. The markdown file, with a table of cases followed by each input in a fenced block, is the default when no such habit exists. Avoid hand-writing an HTML page for this purpose, because text from transcripts, tickets and logs is untrusted.